The developer of a hotel concierge bot has created a dedicated Claude workspace for a resort group that keeps its own Google Cloud Storage bucket. The creation call succeeded, and the developer is unsure what else would show that data really reaches the resort's storage.

Enterprise Frontier Safeguards (EFS) on Claude Platform has a verification step that comes before any real traffic. The developer sends test requests through the workspace linked to the resort, each carrying the resort's user profile ID, the identifier of the customer's approved profile. The aim is to confirm that the bucket attach took effect and that objects arrive.

The resort does the looking: it checks its bucket for the new objects, which on Google Cloud Storage means the customer's own folders. An Amazon S3 customer checks its bucket too. New objects can take time to appear in either service.